**The assistant turn and tool-result turn added per loop pass**

The assistant turn and the tool-result turn are the pair of messages that a Claude API agentic loop adds to its history on each iteration. First comes Claude's previous response in full, with `response.content` passed as is. Second comes a message with role `user`, whose content list holds one or more `tool_result` blocks. In this Python example, `tool_use` is the block in which Claude requested the tool and `result` is what your function returned.

```python
messages.append({"role": "assistant", "content": response.content})
messages.append(
    {
        "role": "user",
        "content": [
            {
                "type": "tool_result",
                "tool_use_id": tool_use.id,
                "content": json.dumps(result),
            }
        ],
    }
)
```